**Q: Edge case for our cost model: a continuation request gets refused with barely anything new produced. Zero charge?**

No, not once replay has started. In Resumable Messages, which is in beta, a resuming request continues a paused turn, and the API replays the incomplete block, the block that was left unfinished. If the request is refused after the API has begun that replay, you pay for the request's input and for any new output.

The rates that apply are those for a refusal partway through the response. They apply whatever the refusal category is, so your model doesn't need a separate branch per category for this situation. Even with little new output, the input of that request is still billed.